**Non-root, read-only root filesystem, dropped capabilities: whose checklist is it?**

Three hardening steps belong on a developer's list when agent tools run on the developer's own infrastructure: use a non-root user, make the root filesystem read-only, and drop capabilities. Managing the container's lifecycle and its networking falls to the same developer. In Claude Managed Agents (beta) this arrangement is the `self_hosted` environment type. A team that would rather leave lifecycle, hardening and networking to Anthropic creates a `cloud` environment instead, where Anthropic runs the container.